**Parsing the result of a Claude Code cloud follow-up in a script**

A script that messages a Claude Code cloud session has three outcomes to handle. A delivered message yields `{ok, session_id, url}`. A failed send, as with an archived or missing session, yields `{ok: false, session_id, error}`. A configuration problem, like a disabled organization policy or an unsupported provider, appears on stderr with no JSON at all. Streaming is not an option, because `--cloud <session-id>` doesn't support `--output-format stream-json`. The JSON shapes come from `--output-format json`:

```bash
claude -p "Rerun the build" --cloud <session-id> --output-format json
```